**Q: How would I spot someone widening the OAuth scopes or token lifetime on an existing federation rule in Claude Platform?**

Watch for `platform_federation_rule_updated` in the Claude API's `GET /v1/compliance/activities` feed. It records an update to an OIDC federation rule, identified by `federation_rule_id`, and has an optional `updates` array. Each entry carries `type`, `current_value` and `previous_value`. For your case, look for entries whose `type` is `oauth_scope` or `token_lifetime_seconds` and compare the two values.

The full set of `type` values, each naming the changed field, is `applies_to_all_workspaces`, `attributes`, `description`, `match_audience`, `match_claims`, `match_condition`, `match_subject_prefix`, `name`, `oauth_scope`, `target_id`, `target_lookup_attr`, `target_type`, `token_lifetime_seconds`, `unspecified` and `workspace_id`.